**Can I draw a fresh sample from production logs each time I test a cheaper Claude API configuration?**

Draw it once and freeze it. A minimal eval for a cost tradeoff (effort, budgets or model choice) uses a fixed set of about 20-30 real requests, and every configuration runs that identical set. The requests can come from production logs, or you can write them yourself.

Know what that size buys. Twenty to thirty inputs are enough to decide whether to keep or revert one change, as long as you repeat trials. The final production cutover has a higher bar, around fifty cases, so plan to grow the set before switching live traffic.